**Key `nextflow run` flags in the nextflow-development skill**

The nextflow-development skill, from the bio-research plugin in Anthropic's knowledge-work-plugins repository, explains four flags of its nf-core run command. `-r` pins the pipeline version. `-profile docker` uses Docker, with `singularity` as the profile for HPC (high-performance computing) systems. `--genome` takes an iGenomes key. `-resume` continues from a checkpoint, and the skill's quick reference uses it to restart a failed run:

```bash
nextflow run nf-core/<pipeline> -resume
```